An aquarium shop's care assistant on Claude Fable 5.1 uses a Python storage helper that prunes blank values to save space:

```python
saved = {k: v for k, v in block.items() if v}  # loses "thinking": ""
```

When the Claude API returns a `thinking` block whose `thinking` text is empty, this line keeps the block but drops the field, and the replayed request gets a 400. A teammate's fix, skipping empty blocks entirely, trades one failure for another. Preserved thinking runs a chain check linking each thinking block to the previous one, and a skipped block can fail it as `predecessor_missing` or `predecessor_reordered`.

Empty thinking blocks are real links in the chain. Store them whole, empty field included, and send them back unchanged:

```python
saved = dict(block)
```